**Q: `run_team` return value in the Cookbook latency notebook: just the answer string?**

It's a dict. In the Claude Cookbook Python notebook "Multi-agent teams under latency pressure and budgets" (September 18, 2026), `run_team` runs a lead agent with its helpers and returns seven keys:

- `answer`: the lead's final text.
- `seconds`: the wall-clock elapsed time, rounded.
- `helpers`: how many helpers were spawned.
- `budget`: the latency budget, which is `None` when none was set.
- `tool_calls`: the total number of task-tool calls.
- `usage`: tool-call counts per agent.
- `log`: the run's full log.

```python
result = await run_team(QUESTION, latency_pressure=True)
print(result["answer"], result["seconds"], result["tool_calls"])
```

`QUESTION` here is the task text given to the lead.